# Timeline: from verdict to edited prompt in the single-agent-loop-kit

This sequence covers the opening stages of step 4, "Keep a subagent, called as a tool", in the skill of Anthropic's single-agent-loop-kit repository.

**Stage 1: a subagent qualifies.** Either its verdict is `as-tool`, or it lost its fold comparison, the eval of its replacement by a skill and tools in the main agent. It will keep its own context and needs no rewrite, so the kit regards the step as a safe early one. Only the access changes: the main agent calls it as a tool, receives a structured result and remains in charge of the conversation.

**Stage 2: coverage is checked.**

```bash
python3 <skill folder>/scripts/chain_coverage.py <traces file> .claude/hillclimb/<flow> baseline --exclude <router> --agent <name>
```

Every chain of agents listed needs a baseline task that runs the whole chain and grades its end. The "Break map" in `PLAN.md` is read next. A touched chain or break with no task means stopping and saying so. The chain must get its task first, while the person decides about a break map gap. In the kit's words, "A change measured on an eval that cannot see its chains has not been measured."

**Stage 3: the tool is specified.** `templates/tool_spec.md` is completed, with "Returns" as the one exception: a conclusion with evidence, not raw data. The name states the job (`diagnose_device`, not `call_diagnostics_agent`) and the description says when to use it. Each call gives the subagent a fresh context and one brief, and returns when it finishes.

**Stage 4: the main agent is edited.** The subagent leaves the list of handoff targets and every rule that names it, so the scored variant can reach it only through the tool. At most one sentence on when to call the tool is added. Every task shares this edit, so each touched line is listed in `change.md`.